In Anthropic's clinical-trial-forecast skill, which builds a Monte Carlo simulation of a trial's chance of success, the report style guide divides work between the narrative and the appendix. The narrative walks through the model's stages and shows, for each adjustment, the data and the modelling choice behind it. Exact mathematics, parameters, scenarios and validation go in the appendix. The guide insists that the narrative be an argument told in prose, with tables holding the numbers and figures in support, and not a table of numbers joined by connective fragments.